**Got SPIRE federation to the Claude API half working by copying a sample. Where are the env vars, the rules my tokens get checked against, and the errors all spelled out?**

Look at the WIF reference. It specifies four areas of Workload Identity Federation (WIF): environment variables, validation rules, profile configuration and errors. The SPIFFE sample for the Anthropic Go SDK, for example, reads these variables:

```go
FederationRuleID: os.Getenv("ANTHROPIC_FEDERATION_RULE_ID"),
OrganizationID:   os.Getenv("ANTHROPIC_ORGANIZATION_ID"),
ServiceAccountID: os.Getenv("ANTHROPIC_SERVICE_ACCOUNT_ID"),
WorkspaceID:      os.Getenv("ANTHROPIC_WORKSPACE_ID"),
```

File-based setups point `ANTHROPIC_IDENTITY_TOKEN_FILE` at the token's path. One error deserves a warning: a failed exchange can return an opaque `401` `authentication_error` with the message `Authentication failed`. The deny reason appears on the authentication history page in the Claude Console.